Walter pays for nearly everything in cash and doesn't own a credit card. His daughter gave him Claude to help with the family history he's writing, but he has left it untouched, expecting a payment form that he can't fill in. He has even thought about borrowing a neighbor's card.

He doesn't need to borrow anything. His present is a Claude gift subscription, and no credit card is required for the recipient to redeem it. Walter can redeem the gift on the web at claude.ai/gift/redeem. Two conditions still apply: a recipient with an active iOS or Android subscription has to wait until it ends before redeeming, and previously purchased gifts expire 365 days after the purchase date.